Getting an instant summary of text selected anywhere in iOS takes one small shortcut on iOS 18 or later. In the Shortcuts app, the "+" button creates it. The "Share" action comes first, with a preferred input type. Next comes the "Ask Claude" action from Claude for iOS, holding a prompt such as "Please summarize the following text: [Shortcut Input]". Adding the shortcut to the Share Sheet is optional and gives easy access. With a name like "Summarize with Claude", it can be chosen after selecting text and tapping the Share button, and its messages use up part of the overall usage limit.